**Claude Skills in Claude Code**

Claude Skills became supported in Claude Code, Anthropic's agentic coding tool for the terminal, with version 2.0.20. The changelog entry for that version has a single line: "Added support for Claude Skills". A related change followed in version 2.0.43, which added a skills frontmatter field for declaring skills to auto-load for subagents.